**Q: Our cluster already runs a Claude Enterprise MCP tunnel stack. Is it safe to call a new install `mcp-tunnel` as well?**

No. Reusing an existing install's name can replace the stack that's running. Pick a different install name that still contains `mcp-tunnel` when any of these is true:

* The `mcp-tunnel` namespace already hosts a running tunnel stack.
* You deploy with Argo CD, and an Application or an earlier install's namespace has that name. The exception is when you reuse your files after a compromise.
* You prefer a different release name.

For the new install only, use the chosen name throughout every step and command, including as the namespace. Write its `values.yaml` in a new directory too, so that the existing install keeps its files.